**Authenticating a session event stream on Amazon Bedrock**

When a developer opens the event stream of a Claude Managed Agents session on Amazon Bedrock (the beta Stream Events endpoint), Anthropic's sample request proves who is calling through an AWS signature. The signing scheme is AWS Signature Version 4, and the signature setting names two things: the region of the request and the `bedrock` service. In curl, both are packed into one string, `aws:amz:$AWS_REGION:bedrock`, and the option that takes this string is `--aws-sigv4`:

```bash
--aws-sigv4 "aws:amz:$AWS_REGION:bedrock"
```